The model dropdown under Default model, in Organization settings > Models, sets the organization default for a Claude Enterprise organization. It offers two options. "Use Anthropic's recommended default" selects Anthropic's recommended model and updates automatically when new models are released. "Choose a specific model" lets the admin pick one from a list, limited to models enabled under Model access on the same page. Clicking "Save changes" applies the choice to every member.